A Claude Enterprise invoice of $50,000 or more on a plan arranged through Anthropic's Sales team can't be paid by credit card, because ACH or wire transfer is the only option at that size. That plan, known as sales-assisted Enterprise, otherwise lists credit card, ACH, and invoicing as payment methods, with multi-currency support. An organization buying online has narrower choices: payment is in US dollars alone, by credit card or ACH bank transfer, and invoicing requires contacting Sales. The online option is the self-serve Enterprise plan.